# Questions and answers: Anthropic Java SDK 2.65.0 to 2.71.0

**Where does the relay token for an MCP tunnel come from?**
For the MCP (Model Context Protocol) tunnels beta, version 2.67.0 (2026-09-30) began returning the relay `token` in the create response. The token is one-time. The release also added a `transport` object to Tunnel, which is read-only.

**What did 2.67.0 change for Managed Agents sessions?**
Idle events received `stop_details` and a refusal stop reason, and session errors received repository error types.

**When did the Organization API leave its pre-release state?**
Its endpoints became generally available in 2.67.0. The Admin API grew in the same release, with Claude Enterprise analytics, per-user usage and cost reports, and Plugins and Plugin Marketplaces among the additions.

**In what order did the 5.5 models arrive?**
`claude-opus-5-5` was first, in 2.65.0 (2026-09-22), alongside inline tool definitions and MCP tool-list pinning (beta). `claude-sonnet-5-5` followed in 2.66.0 (2026-09-28) and `claude-haiku-5-5` in 2.69.0 (2026-10-07).

**What more could code learn about a model from 2.69.0 on?**
Model objects gained `line`, and `/v1/models` gained lifecycle stage fields plus a filter. Model capabilities began covering web search and code execution support, and `disabled` was added to their thinking types.

**What separated 2.70.0 from 2.71.0?**
Version 2.70.0 (2026-10-08) listed one feature, getters and builders on the structured output classes. Version 2.71.0 (2026-10-09) added types for the Chat and Cowork unified analytics metrics, and gave Managed Agents workflows, multiagent configuration and thread status filtering.